**Q: Is `computer_20251124` still the tool to send? I'm changing our desktop-automation agent from Claude Opus 5.5 to Claude Opus 5.6 and hoped to touch only the model.**

Changing only the model won't work. Claude Opus 5.5 accepts the `computer_20251124` computer use tool on Amazon Bedrock, but Claude Opus 5.6 returns a 400 error for it.

The migration has two parts:

1. Replace `computer_20251124` with the `computer_toolset_20260801` toolset.
2. Update your agent loop, the code that runs the model's computer use calls and sends back results, so that it works with the toolset.

Plan for both steps when you move a Bedrock computer use agent to Claude Opus 5.6, since the agent loop needs changes along with the tool definition.